A team pinned to a Claude SDK version that predates dynamic workflows may be tempted to add a cast or suppress the type checker so the `multiagent_20261001` block and the `workflow_run.*` events pass. Claude Managed Agents (beta) integrations should avoid both workarounds. Upgrading comes first (1.13.0 or later for Python). Where the upgrade is declined, or the types haven't shipped in any release yet, the request is made outside the SDK, with cURL or `ant`, along with a note to upgrade.